Transcripts from agent sessions, including those a scheduled deployment starts on a cron schedule, remain stored until they are deleted, because a session is a stateful resource. The data handling status for `/v1/agents`, `/v1/sessions` and `/v1/environments` lists zero data retention (ZDR) as not eligible, apart from the self-hosted case under Legacy ZDR. HIPAA is listed as not eligible for every sub-feature. These terms belong to Claude Managed Agents, which is in beta.